Every new hire at Oskar's engineering firm needs a Zoom account and then a welcome meeting under that account. The meeting step needs an ID that exists only after the account is made.

In the chain pattern of the Zoom plugin's authorization-patterns reference (partner-built `zoom-plugin`, anthropics/knowledge-work-plugins), each operation is an object with a `name`, its `requiredScopes` (OAuth permissions) and an async `execute(token, previousResults)`. The example `userMeetingChain` runs `createUser`, which needs `user:write:admin`, and then `createMeeting`, which needs `meeting:write:admin`. The second step finds the new user's ID by looking up the `createUser` entry in `previousResults`.

```javascript
const userMeetingChain = [
  {
    name: 'createUser',
    requiredScopes: ['user:write:admin'],
    execute: async (token, previousResults) => {
      return await createUser({
        email: 'new@example.com',
        firstName: 'New',
        lastName: 'User'
      }, token);
    }
  },
  {
    name: 'createMeeting',
    requiredScopes: ['meeting:write:admin'],
    execute: async (token, previousResults) => {
      const user = previousResults.find(r => r.name === 'createUser').data;
      return await createMeeting(user.id, {
        topic: 'Onboarding Meeting'
      }, token);
    }
  }
];
```